A team that wants bugs caught ahead of human review needs each pull request examined without anyone having to ask. In Claude Code, the integration that gives automatic review on every pull request is Code Review. It belongs to the group of integrations that connect Claude Code to outside tools, alongside Chrome, GitHub Actions, GitLab CI/CD and Claude Tag.